Used as `memory` on the Messages API endpoint `/v1/messages`, Claude's memory tool is HIPAA eligible. The tool lets Claude create, read, update and delete files that last between sessions, with the developer's application carrying out each operation on storage it controls. The HIPAA status is "Eligible" with no further details attached. The restriction concerning Covered Models is part of the tool's separate zero data retention status.